**Why a goal survives a login failure in the desktop app**

Hosts such as a cloud session or the desktop app handle credentials on your behalf and recover access without your help. For that reason, a turn that fails on authentication there leaves the completion condition running in Claude Code untouched. The outcome is different if Claude Code is managing its own credentials: the same failure counts as an error you have to fix, and it clears the active `/goal`.